Streaming events from a Claude Managed Agents (beta) session, sending events to it and opening its trace all need the session's identifier. In Rust, that identifier first appears when the session is started. The Anthropic Rust SDK returns a session value whose `session.id` holds it, and the call that produces the value is `client.beta().sessions().create(params).await?`, where `params` is a `SessionCreateParams`.

```rust
let session = client.beta().sessions().create(params).await?;
let events = client.beta().sessions().events();
let mut stream = events.stream(&session.id).await?;
```

No beta header has to be added by hand. Cloud platform clients other than `platforms::aws` and `platforms::google_cloud` lack these methods.